**How narrow should the handler for garbled tool input be?**

*Experienced with the Claude SDKs, first time using `eager_input_streaming`.*

As narrow as the parse error itself. Eager streaming skips API-side validation of tool input, and the SDKs raise when the JSON is completely unparseable. In Python that is a `ValueError` from the stream iterator. Your handler should respond to that error and nothing else.

The SDK's typed API errors, including `RateLimitError` and `AuthenticationError`, must be rethrown. A broad catch would classify a rate-limit or authentication failure as malformed JSON and send it down the wrong recovery path.

Give the handler a retry cap as well, so that repeated parse failures end the loop after a fixed number of attempts.